Classic, Decoupled, Inline, Balloon and multi-root are types of editor in CKEditor 5, a rich-text editor used in JavaScript projects. Setting the editor up includes deciding which of these five to use. Help with that decision comes from the CKEditor plugin for Claude, which is listed in the Claude plugin marketplace on claude.com.